# Questions and answers: fast feedback and measurement at Spotify

These answers draw on what Niklas Gustavsson, Chief Architect and VP of Engineering at Spotify, told Boris Cherny, creator of Claude Code at Anthropic, in an "Office Hours with Boris Cherny" interview.

**How large was Spotify's engineering organization?**
Gustavsson put it at 2,900 engineers.

**Did Spotify start shipping quickly because of AI agents?**
No. Gustavsson said that shortening the path from a developer's idea to production is something the company has optimized for as long as Spotify has existed. Agents, he added, "are certainly part of that loop as well."

**Why does the company care so much about iteration speed?**
Spotify has lots of ideas that it wants to validate and explore. Feedback on them may come from internal users or from external users. In both cases, Gustavsson said, the company found that faster iteration let it build better products and ship them to users faster.

**How did Spotify intend to show that AI tooling benefits users?**
It wanted to tie engineering output to user value and revenue. The plan was to connect engineers' deliverables, meaning pull requests (proposed code changes, or PRs) and deployments, to "work items", which represent planned work. Work items in turn connect to A/B tests and rollouts, and from there Spotify could attribute back and say what a given PR contributed to user value.

**Was that attribution already working?**
Gustavsson described it as unfinished: "That's the idea, and we're trying to build those connections right now."